A pull request for a pet-adoption matching service adds a utility that requests one identity token for every address in a config list: Claude, a maps backend and a photo store. The reviewer pauses at that line.

The service calls the Claude API through Workload Identity Federation with Idira Secure Workload Access (SWA), using the Python `spiffe` library. A JWT-SVID is the short-lived token that carries the workload's identity, and its audience says who it is meant for. In `fetch_svid`, `audience` is a set of strings, and for Claude it should contain one entry:

```python
from spiffe import JwtSource  # pip install spiffe

AUDIENCE = "https://api.anthropic.com"
jwt_source = JwtSource()
svid = jwt_source.fetch_svid(audience={AUDIENCE})
```

If the token also listed the maps backend's audience, that backend could present it to Anthropic. The token fetched for Claude should therefore request only `https://api.anthropic.com`.